**Code review: printing setting origins for a Claude Tag Slack workspace**

A teammate wrote a Python function that reports where each setting of a Slack workspace comes from. Its argument is the parsed JSON body from Get Slack Workspace, the beta Claude API endpoint `GET /v1/organizations/claude_tag/slack_workspaces/{id}`.

```python
def report(workspace):
    print(workspace["workspace_id"])
    for name, origin in workspace["sources"].items():
        print(name, origin["type"])
```

**Comment 1: wrong location for `workspace_id`.** The top level of the example response has `id`, `created_at`, `settings`, `slack`, `sources`, `type` (`"slack_workspace"`) and `updated_at`. The `workspace_id` field sits inside `slack`.

**Comment 2: `instructions` breaks the loop.** The example's `settings` contains `enabled`, `environment_id`, `guest_policy`, `instructions`, `model` and `reply_mode`, and `sources` has one member for each. Five of those members are single objects such as `{"slack_channel_id": "slack_channel_id", "type": "slack_channel"}`. The `instructions` member is an array of such objects, so `origin["type"]` fails on it.

**Comment 3: using `sources` is correct.** That object names the settings level each value comes from, whether or not the request set the `include_inherited` query parameter.

A corrected version also prints each value:

```python
def report(workspace):
    print(workspace["slack"]["workspace_id"])
    for name, origin in workspace["sources"].items():
        value = workspace["settings"][name]
        if isinstance(origin, list):
            print(name, value, [o["type"] for o in origin])
        else:
            print(name, value, origin["type"])
```

On the example response, `guest_policy` and `reply_mode` print as dictionaries, since their values are the objects `{"type": "allow"}` and `{"type": "automatic"}`.